A travel-booking startup runs staging on a GKE Autopilot cluster and production on a GKE cluster that caches name lookups on each node. The developer deploying an itinerary agent asks whether one sandbox configuration can serve both.

It can't quite, because self-hosted Claude Managed Agents needs an extra line in `cma-values.yaml`, the sandboxes chart's values file, for two GKE DNS setups. Autopilot clusters use Cloud DNS for GKE, so staging gets:

```yaml
gke: {dns: cloudDns}
```

Production uses NodeLocal DNSCache, which needs an upstream address as well:

```yaml
gke: {dns: nodeLocalCache, kubeDnsUpstreamIP: <address>}
```

Replace `<address>` with the cluster IP of the `kube-dns-upstream` Service in `kube-system`, which this command prints:

```bash
kubectl -n kube-system get svc kube-dns-upstream -o jsonpath='{.spec.clusterIP}'
```

Add the line that matches each cluster to its file before running `helm install` for the sandboxes chart.